Hye-jin's export of Claude projects stops early on some nights, producing a file with a fraction of the usual rows. Her loop requests 100 items at a time and quits as soon as a batch comes back with fewer than 100, a habit she carried over from other APIs.

That stopping rule is wrong for the Compliance API's List projects endpoint, `GET /v1/compliance/apps/projects`. A page can hold fewer projects than the `limit` query parameter asked for, and it can even hold none, while the response's `has_more` field is still true. A short or empty `data` array therefore does not mark the end of the results.

She rewrites the loop to ignore the size of `data`. While `has_more` is true, it passes `next_page` as the `page` parameter and requests again. It ends only when `has_more` is false.